**Q: We've run one competitive brief. How often should we be redoing this kind of research?**

The competitive-brief skill in Anthropic's Marketing plugin (knowledge-work-plugins repository) recommends three rhythms rather than one. A deep competitive analysis, which means full research across all sources, is recommended quarterly. Competitive monitoring is lighter and monthly: a scan for new announcements, new content and changes in messaging. Real-time alerts are ongoing, and the skill suggests setting them up for competitor brand mentions, press and job postings. A team following this cadence would repeat the full analysis four times a year.